**Turning off web tools or memory for part of Claude Desktop**

An administrator may want web search or web fetch switched off in Code alone, or switched off everywhere but Code. Claude Desktop made that possible on 2026-12-10 with v19.9903.0: the entry for `WebSearch` or `WebFetch` is written as an object holding `tool` and `surfaces`. To switch off Claude's memory outside Code, the entry to add is `mcp__memory`. Both kinds of entry go in the managed configuration key `disabledBuiltinTools`.